# Annotating a draft plan for a Claude Enterprise MCP tunnel certificate option change

An operator's tunnel has one Docker Compose install and two added hosts. The new certificate option arrives through a second install that replaces the first. The operator's draft read:

> a. Start today, while the CA replacement finishes in the background.
> b. Remove the first install to get it out of the way.
> c. Set up the second install.
> d. Count the tunnel clients afterward.

**Line a** is a blocker. A certificate authority (CA) replacement has to be finished before the option change begins.

**Line b** assumes that early removal is a free choice. It is a check with three conditions, and failing any one means skipping it. The second install must need a CA that the tunnel doesn't have yet, another install must be using the tunnel's second CA, and no install other than added hosts may share the first install's CA. This tunnel has no other install using a second CA, so early removal is skipped.

**Line d** is in the wrong place, because staying within three tunnel clients (pods and hosts) is the first step. With two added hosts, one of them is removed to make room. A Helm tunnel that already runs three clients makes room differently: lower one install's `gateway.replicaCount` and apply the change first.

**A step is missing** as well, since the draft never chooses a name or directory.

The corrected plan, after the CA replacement completes, has four steps in order:

1. Remove one added host to stay within three clients.
2. Choose another install name and a new directory.
3. Check the early-removal conditions, and skip the removal.
4. Set up the second install.